**Getting a scripted review past Claude Code's trust check**

A script with no terminal to answer a trust question is refused unless it handles workspace trust itself. One route is an environment variable:

```bash
CLAUDE_CODE_DISABLE_ULTRAREVIEW_TRUST_CHECK=1
```

The other is the `--trust-workspace` flag, which accepts no value; any PR number or base branch has to come ahead of it on the command line. Users at a terminal are simply asked. This requirement was placed on `claude ultrareview` in Claude Code 2.1.309.